**Q: Claude read the number on my gauge photo but got the units wrong. Has anyone fixed something like that just by changing the prompt?**

Yes. The Claude Cookbook's vision notebook (published May 8, 2024, with its model set to `claude-opus-5-5`) showed that exact failure on a speedometer. Asked "What speed am I going?", Claude first reported 140 kilometers/hour when the correct reading was 140 miles/hour. Two example exchanges were then placed earlier in the Messages API conversation: a speedometer image at 70 answered "You are going 70 miles per hour." and one at 100 answered "You are going 100 miles per hour." With those in place, the reply to the original image became 140 miles per hour. Image examples don't succeed every time, so try them on your own gauge photos.